If a dimension stays `null` on all rows despite being grouped, and filtering on it finds nothing, it may not apply to the caller's organization type. Claude's beta Usage and Cost Analytics API serves both Claude Console and Claude Enterprise organizations and generally handles a mismatch this way, without an error. A Claude Enterprise organization sees it with the Console-only `api_key_id`, and a Console organization sees it with the Enterprise-only `slack_channel_id`. Both types can rely on `model` and `actor`.